An open-source maintainer, Viktor, is about to publish his plugin catalog under the name `tools`, which was the first word that came to mind during testing.

That choice deserves a second look before he pushes. In Claude Code, a plugin marketplace is identified by the top-level `name` in `.claude-plugin/marketplace.json`, and a user can't have two marketplaces with the same name. If another author also picked `tools`, a person couldn't keep both that marketplace and Viktor's.

So before pushing the directory to a git host, he sets a name other authors are unlikely to pick, perhaps one built from his project:

```json
"name": "viktor-geodata-plugins"
```

The name also appears in each plugin's install id, `<entry-name>@<marketplace>`, which is what users type to install. Exact official names such as `claude-plugins-official` are reserved and refused when the marketplace is added.